To confirm that a code execution tool object lists the direct caller among its allowed callers, PHP code on v1 of the Claude API SDK (API version `2026-10-21`) must search for the enum's value, since the property no longer keeps the case that was passed in.

```php
$tool = CodeExecutionTool20250825::with(allowedCallers: [AllowedCaller::DIRECT]);

// Before v1
in_array(AllowedCaller::DIRECT, $tool->allowedCallers, true);

// In v1
in_array(AllowedCaller::DIRECT->value, $tool->allowedCallers, true);
```

The older form quietly yields false in v1. The expression that matches is `AllowedCaller::DIRECT->value`.